**Default cloud environment in Claude Code**

The default cloud environment is one that Claude Code's cloud session features create automatically for a user who doesn't have a cloud environment yet. A cloud session runs Claude Code on cloud infrastructure, Anthropic-managed by default, and can be started from claude.ai/code, the Claude mobile app, the Desktop app, or a terminal with `claude --cloud`. Automatic creation has one exception: when an organization has turned off personal environments, its members choose an organization-shared environment or a self-hosted environment instead.